An engineer on a hotel-booking chatbot keeps a wiki table, written some months ago, of what each Claude model does by default and which settings it accepts. He plans a cost review from that table, and the team is also considering a move to Amazon Bedrock.

A table like this goes stale. On Claude Platform, per-model defaults, parameter support and per-platform feature availability change across releases. Four questions need a fresh lookup in Anthropic's current documentation or the live Models API:

- What happens when a request omits `thinking` or `effort`?
- Does this model accept `effort`, a setting that trades cost for intelligence?
- Which effort levels does it support?
- Is the feature available on Amazon Bedrock, Vertex AI or Microsoft Foundry?

He looks up each answer for the exact model and platform in question before sizing any saving, and he treats none of them as known from memory.